**Q: I've got a cluster of eval failures on our Claude-powered app that defies classification. Not missing content, not the grader, not infra, not layout, not noise. Now what?**

A: Treat the misfit as information. `/claude-api hillclimb` sorts stalled-loop failures into five root-cause buckets: artifact gap, grader disagreement, harness/infra, structural, and variance. A failure matching none of them suggests that the artifact you're tuning may not be the bottleneck for that slice of cases. The option to weigh is changing the hill-climb's target. It's raised as an offer for you to decide on, and the cases shouldn't be forced into the nearest bucket, since each bucket prescribes a remedy for a cause that these failures don't show.